# Rolling out claude-tag-oncall in five steps

The claude-tag-oncall plugin, published in Anthropic's `anthropics/claude-tag-plugins` GitHub repository, gives @Claude in Slack a set of oncall skills. Its README suggests adopting them in five steps:

1. Set up oncall with `oncall-init`, which writes the team's section of the oncall memory, the shared notes that every channel reuses.
2. Start with the handoff, the report passed from one oncall to the next at rotation change.
3. Ask for sitreps (short situation reports) during real incidents.
4. Use `incident-investigate` on real incidents and alerts with a person working alongside.
5. Add a periodic self-review routine, plus any other sweeps the team wants.

The README gives two reasons for putting the handoff so early: it is low risk, and it shows quickly whether Claude is reading the right sources. At the end of a rotation the team runs it by hand once ("run the oncall handoff"). The outgoing oncall corrects the report, and the incoming oncall asks questions in the thread. After that the team asks @Claude to schedule it, for example with "run the handoff every Monday 09:00", so that it runs by itself at every rotation change.

Investigation arrives in step four, with a person checking the work. The README advises using it first in incident channels, which are short-lived channels opened per incident. In the monitoring channel, the team's standing channel where alerts land, the way to use it is to reply under whatever raised the problem, whether that was an alert bot's post or a person's own report. Each finding includes a query or link, and the person is meant to run it and compare it with what they would have checked themselves. The skill then carries out the fixes that the person confirms.